**My MCP server's load test numbers look suspiciously good. What gives?**

*I hammered one tool with the same query using the MCP Inspector and the latency was fantastic, much better than my users report. I'd love to believe it, but I don't.*

The fixed argument may be the cause. A server that caches results or dedupes identical requests looks far faster under one repeated argument than under real traffic. The MCP Inspector's load testing has two ways to vary each call's arguments: placeholders such as `{{seq}}`, which are filled in per call, and `--load-args-file`, which supplies one argument object per line of an NDJSON file. The two can be used together:

```bash
mcp-inspector --cli <server> --method tools/call --tool-name search \
  --tool-arg id=user-{{seq}} --load --load-args-file args.ndjson --load-duration 30
```